A support engineer is reading the code of a Windows app that a fitness studio uses for Zoom classes. Two callbacks about expiry have nearly the same name, and she must label each one correctly in the logs.

Both belong to `IAuthServiceEvent`, the authentication event interface of the Zoom Meeting SDK. The Virtual Method Implementation Guide in the partner-built Zoom plugin (Anthropic's knowledge-work-plugins repository) separates them. `onZoomIdentityExpired()` signals that the Zoom identity has expired and the token needs regenerating. `onZoomAuthIdentityExpired()` is the advance notice: the Zoom auth identity is expiring soon, with a 10-minute warning. She labels the first as an expiry and the second as a warning. The guide shows logging for the first:

```cpp
void AuthServiceEventListener::onZoomIdentityExpired() {
    std::cout << "[AUTH] Zoom identity expired! Need to regenerate JWT token." << std::endl;
}
```

It adds that with JWT auth only `onAuthenticationReturn` fires.